# Post-incident review: the report that never reached Claude

**System.** An analytics assistant on the Claude API uses async tools, a feature for custom tools on models that support it. Its `build_report` tool takes several minutes, so the loop answers each call immediately with a running result (`"status": "running"`) and is meant to send the output later as a late result.

**Symptom.** Users were told that the report was in progress and then heard nothing more.

**Cause.** The loop exited on any response with a `stop_reason` of `end_turn` and no tool call. Claude can produce such a response while a call is still running, for instance to answer the user or to report on one call while another continues. That is an ordinary step in the conversation, but a loop that quits there never delivers the result.

**Fixes.**

1. The loop now exits only when no call is running.
2. After `end_turn`, it waits until a running call has something to send. No `wait` call exists at this point, so there is nothing of that kind to answer.
3. It then sends a `user` message holding the late results and handles whatever comes back, which can be tool calls or another end of turn. That message is never recorded as the user approving a risky call.
4. The wait has a limit that the application chooses, set longer than the slowest tool takes. Once it passes, the loop ends the calls.

**Second defect found.** The loop stored every response, including one whose `content` had no blocks. A turn-ending response can be empty like this and should be left out of `messages`. The API does accept it with a late result after it, but Claude might then call `wait` instead of reporting the result.